**What a FHIR response should carry**

Each response from a FHIR API should declare `Content-Type: application/fhir+json`. After a successful create, the 201 Created reply needs a `Location` header such as `/Patient/{id}`. Version information appears in two places: returned resources hold `meta.versionId` along with `meta.lastUpdated`, and the `ETag` header takes the form `W/"{versionId}"`. These requirements are items on the implementation checklist of the fhir-developer skill, found in Anthropic's Claude for Healthcare plugin.